**Q: The key I use for everyday development on Claude Platform gets "not found" whenever I fetch a flagged message. The message definitely exists. Is the ID wrong?**

Suspect the credential first. In the Safety Cases API on Claude Platform, a message read (a request to read a flagged message) returns a 404 error when it is sent with a Developer API key. Message reads take an access token for flagged messages, so send one of those.

Check your environment as well. If `ANTHROPIC_API_KEY` or `ANTHROPIC_AUTH_TOKEN` holds some other credential, unset it:

```bash
unset ANTHROPIC_API_KEY
unset ANTHROPIC_AUTH_TOKEN
```

Should every read still return 404 with the right token, compare your requests with the limits on message reads and try again later.